**Workers in the self-hosted Claude Managed Agents Compose stack**

Workers are the part of the self-hosted Claude Managed Agents Docker Compose stack that run agent sessions, and they put each session in a sandbox container of its own. They run alongside two other pieces: the server and the PostgreSQL database that belongs to it. Because the containers where agent tools execute live on the Docker host itself, this development stack should run only on a machine that holds nothing you need to protect.